An agency registered its client's museum guide app in the Claude Console under a sandbox workspace while testing. With launch near, it wants visitors' usage charged to the production workspace, but finds no way to move the registration.

The app uses Claude for Foundation Models (the beta Swift package for Apple's Foundation Models framework on the OS 27 betas) with App Attest, which lets it ship without an API key. Its registration, called an app integration, belongs to exactly one workspace. That workspace is billed for the app's usage and can't be changed after creation.

The agency creates another integration at `platform.claude.com/keys/app-integrations`, picks production from the **Workspace** dropdown, and passes the new client ID to `.appAttest(clientID:)`. Before choosing, it checks one setting: App Attest doesn't work in a workspace where Anthropic Human Review is turned off.